**Troubleshooting a financial plan analysis in Claude with Opus 5.5**

*The analysis finds few connections between my accounts and my taxes.* Check whether the document set is complete. Claude Opus 5.5 looks for interactions among tax returns, investment statements and Social Security estimates, and it can find more of them when it has the whole picture. Supply everything at once.

*Uploading many files one by one is tedious.* When the documents are already on your computer, use Claude Desktop, which can read them straight from a folder.

*My plan has many variables that depend on each other.* Open the model menu and raise the effort level. The setting is optional and is suggested for complex, interdependent variables.

*I'm worried that a large plan will hit context limits.* For complex plans with many accounts, tax considerations and interdependent variables, Claude handles longer-running analysis without hitting those limits. It spins up sub-agents, which are helpers that each take part of the work, to model different scenarios in parallel, and then it synthesizes their results.

*The task is still running and I have other work to do.* Financial modeling covers many variables and scenarios, and you don't need to sit and watch it. Start another task from the sidebar. The dot or icon next to the modeling task in the sidebar changes when that task needs your attention.

*The results look solid. Can I act on them?* Have them checked first. Opus 5.5 bases its outputs on the documents you provide, so review any strategy with a qualified financial professional.